**Q: Our company has contracted rates, but Claude Code reports spend at list price. Can I fix that in my own settings file?**

The setting you're after is `modelPricing`, which has Claude Code report spend at your organization's contracted rates instead of list price. You can't set it from your own files, though. It works only in managed settings, the configuration that an organization deploys.

Adding the key to your user file (`~/.claude/settings.json`), a project file (`.claude/settings.json`), or a local file (`.claude/settings.local.json`) isn't supported. Ask whoever deploys your organization's managed settings to add `modelPricing` there with the contracted rates.